At a battery-materials lab, two chemists do similar work in the Claude Science desktop app, one on a newer app version and one on an older version. The lab's activity export shows extra entries for the first chemist and extra transcript messages for the second. The developer suspects a parsing bug.

Both patterns are expected in the Compliance API for Claude Enterprise, where Claude Science activity appears as local sessions with `product_surface` set to `claude_science`. The list can include separate sessions for the app's own background work, such as naming the conversation. On newer app versions, that background work includes the reviewer and delegation tracks. On older versions, some of the work shows up as extra messages inside the conversation's own transcript.

The export should keep these records, and its totals should be labeled as session records instead of conversations a chemist started.